**What do the Agent Proxy's block types actually cover on AWS and Google Cloud?**

These are examples for four types of the self-hosted Agent Proxy's best-effort `SELF_HOSTED_AGENT_PROXY_BLOCK_DANGEROUS_CLOUD_CALLS` blocks:

* `secrets`: AWS Secrets Manager, the Systems Manager API, and KMS; Google Secret Manager, Parameter Manager, and Cloud KMS.
* `credentials`: STS and IAM on both clouds; some AWS calls that return another service's token; Google API keys, `setIamPolicy` calls, and services such as Cloud Build and GKE.
* `compute`: EC2 and EBS; Compute Engine calls that write, or that read a VM's serial console output or screenshots.
* `storage`: S3 copies and batch deletes; some Cloud Storage copies.

With any type listed, some indirect calls also fail, such as AWS CloudFormation calls, Google Cloud batch requests, and form bodies sent to Google APIs.